Because the step cannot be undone, review the list of disabled features first and compare it with what your Claude Platform workspace relies on. Some features stop being available once the step is taken, and the change is permanent. The step is attaching a customer-managed encryption key, one of the storage and key decisions that come up with Anthropic's beta Enterprise Frontier Safeguards (EFS).